**Three ways to identify a case within a TestDino manual run**

Picking out one case in a TestDino manual run does not depend on a single identifier. A case key such as `TC-156` is accepted. So is the ID of the underlying test case, and so is the row ID that the case has within the run, called the run test case row ID. The TestDino plugin's `testdino-manual-runs` skill notes that any of these three can be supplied as the `rtcRef` parameter of the manual-run tools.